Claude Code contribution metrics are designed, according to Anthropic, to complement a team's existing engineering KPIs (key performance indicators). In its January 29, 2026 launch post, Anthropic recommended using them alongside DORA metrics, sprint velocity or other measures. The aim of combining them is to understand directional changes that come from bringing Claude Code to a team.